**Q: Claude keeps coming back to ask whether its work is what I wanted. How should I phrase tasks so it can tell for itself?**

State a target, and make it quantifiable. Claude Academy's AI-native SDLC playbook recommends this so that Claude can check the work without asking you. Three examples of the form:

- "All tests in test_status.py pass."
- "The screenshot matches the attached mock."
- "The endpoint returns 200 with the new field."

Each of these names a condition that Claude can check by running something and reading the result. Pick the one that fits the job: a test file, a mock to compare against for UI work, or a status code and a field for an endpoint.